**What should a Drive cleanup prompt for Claude in Chrome say? I want to see the plan before anything moves.**

Spell out where to look, what to do, and when to stop for your review. A prompt for the Claude in Chrome extension, working in Google Drive, can read like this:

```
Organize my Google Drive.
- Scan Downloads, Shared with me, and the root level
- Create folders based on what you find (by project, file type, or year)
- Move files into those folders
- Flag anything you're unsure about or think I should delete

Before moving files, show me your proposed folder structure and any files you're uncertain about. I'll review before you finalize.
```

The closing instruction is the part that asks Claude to present the folders and the uncertain files first, ahead of any moves.